Picture a product with a TypeScript web backend and a Python batch job, both meant to use Claude through the same Google Cloud project with Anthropic as operator. Each side installs its latest SDK release:

```bash
npm install @anthropic-ai/google-cloud-sdk
pip install -U "anthropic[google_cloud]"
```

The backend then writes `import { AnthropicGoogleCloud } from "@anthropic-ai/google-cloud-sdk"` and calls `new AnthropicGoogleCloud()`. The job writes `from anthropic import AnthropicGoogleCloud` and calls `AnthropicGoogleCloud()`. Both are the beta clients for Claude Models on Google Cloud (Anthropic managed).